When debugging a session that behaves differently from its stored agent in the Claude Managed Agents beta, one response object reveals both what the session runs with and where it came from. For a session created with `agent_with_overrides`, the response's `agent` object displays the post-override configuration. Overrides create no new agent version, so the link to the base agent survives in two fields of that object, `id` and `version`.